Chats in the unified Claude experience are returned by the Compliance API's chat endpoints (Claude Enterprise only) in the same way as other chats. One that continues in a session in the cloud still arrives as a single chat. Claude's work in that session is recorded in each message's `content`: a `tool_use` block gives the tool's `name` and `input`, and a `tool_result` block gives the output, paired by `tool_use_id`. A `tool_result` block can also hold connector text kept in a file. Some documented items are not returned in chat messages.